**Using `mcp_elicitation_id` to find the applied answer (Amazon Bedrock, beta)**

`mcp_elicitation_id` is the id of the `agent.mcp_elicitation` event that a response answers in a Managed Agents session on Amazon Bedrock, and it is also the key for finding the answer that the service applied. Look for an event with that `mcp_elicitation_id` in the session's event list, not in a child thread's list. If there is none, the elicitation still waits only if its id is in `stop_reason.event_ids` of the latest status event of a thread that is not `terminated`.